A restaurant owner has watched hours of videos about AI and still freezes when she tries to use it for her own business. She wants lessons that make her do the work herself.

Claude Academy is built on a principle Anthropic calls "Learning takes effort." Its use cases, tutorials, and courses encourage learners to practice with Claude as they go, and it includes a library of step-by-step tutorials. The exercises encourage reflection and experimentation so that learners can discover what works best for them when using AI. In its post of August 20, 2026, Anthropic said it believed the Claude Academy experience at that time was the most rigid it would ever be. The company expected that with Claude it would be able to deliver very personalized learning activities and exercises at a scale that had not been possible before.